**Delivering session config from Kubernetes**

Platform engineers who keep hooks, skills or settings in Kubernetes can hand them to self-hosted Claude Code sessions through a volume mount. The runner, which is the process that executes those sessions, seeds each one from its host config directory (default `~/.claude`). A read-only mount on Linux, placed at that directory or at or under one of its Claude Code folders like `skills/` or `hooks/`, lets a ConfigMap or Secret supply the content. This needs v2.1.339 or newer. Credentials don't belong there, since every file in the volume is readable by sessions. Self-hosted environments are in public beta for Team and Enterprise plans.